**Checking both the log and the feed against your copies**

Two questions can come up long after an Access Transparency event was recorded. Is it still committed in the beta transparency log? Does the Activity Feed still serve it the same way? Events you exported and retained help with both. For the second, pull the same range again and compare it with the retained set. For the first, feed the retained set to `axt-verify events FILE`, which proves commitment under the current checkpoint without consulting the feed.